`/plugin marketplace add <source>` adds a plugin marketplace (a catalog of plugins) from inside a Claude Code session, and `/plugin market` works as a shorter form of `/plugin marketplace`. The shell equivalent, `claude plugin marketplace add <source>`, takes the same sources: a GitHub repository, a git repository on any host, a local directory or file, or the `https://` URL of a hosted `marketplace.json`. To confirm success, run `/plugin` and check the **Marketplaces** tab.

```text
/plugin marketplace add https://example.com/marketplace.json
```